Triangulating a value with multiple valuation methods is the first principle on a list of five for financial models built with Claude. Market evidence appears twice on that list, once as considering market comparables and once as validating against trading multiples. Appropriate risk adjustments and clear documentation of key assumptions complete it. The list is headed "Valuation Principles" in `creating-financial-models`, a skill published in Anthropic's claude-cookbooks repository.